# Design note: response blocks that our history store must keep

**Context.** Our agent calls the Claude beta Messages API (`POST /v1/messages`), which is stateless across turns, so we resend earlier assistant turns in `messages`. Two block types would be lost by a store that saves only text and tool calls.

**`mcp_tool_listing`.** This block holds the list of tools that an MCP server returned while an earlier response was produced. It has an `mcp_server_name`, matching the name declared in `mcp_servers`, and a `tools` array. When the assistant message goes back unchanged with the block inside, the API uses that listing for the matching `mcp_toolset` (the object that configures one server's tools) and does not query the MCP server again.

We have a second route to the same listing. Copying the block's entries into the optional `tools` array of the `mcp_toolset` pins them: the server is not asked before sampling, and the toolset contains exactly those entries after `default_config` and `configs` are applied.

**`fallback`.** This block marks the boundary between content produced before and after a fallback hop. Echoed in `messages[].content`, it is accepted and is not rendered into the prompt. The API does not check it against the request's `fallbacks` chain or top-level `model`.

Its position matters. With thinking runs on both sides, omitting the block gets the request rejected, and so does moving it into the middle of a single run. Some blocks preceding the turn's final `fallback` block must be left out, with no `tool_result` sent for an omitted `tool_use`.

**Decision.** The store keeps both block types in their original order.